# Worked Example: A Fractions Request in `k12-check-for-understanding`

Suppose a teacher writes: "We just finished fractions. I need to see who got it before I move on." This example follows what `k12-check-for-understanding`, a skill in Anthropic's anthropics/k12-teacher-skills repository, directs Claude to do.

**Loading the skill.** The teacher did not ask by name for a check for understanding, formative check, quick check or exit ticket. The second sentence is still an implicit signal that the skill's description lists as a trigger. The skill is to be loaded before Claude asks anything about grade, standard or topic.

**Spending the one question.** Step 1 permits at most one question, and only if the answer changes the items. Here the grade is neither stated nor inferable, so Claude asks for it before grounding in the standard. "Fractions" spans several grades, and the standard decides the number values, the representations and what is on-grade. The other permitted question is which standard to use when a topic maps to two plausible ones. Claude is not to ask how many items the teacher wants, or about format or rigor.

**Confirming the focus.** In Step 3, Claude selects one learning component, a separable idea within the standard. It describes what students are asked to do in one plain sentence in a teacher's words, names any constraint, gives one line on why, and asks one direct question. It waits for the answer before Step 4. If the teacher picks a different component or more than one, that choice becomes the scope anchor, restated with its rationale in one line.

**Describing errors.** Asset-based language applies to both output files and all chat messages. The skill's model is "treats the denominator as a count of parts rather than the size of each part" in place of "fragile understanding of denominators."